**Finding a lawyer before clearing a launch**

In the US the place to begin is the state bar; in England & Wales, the SRA or Bar Standards Board; in Scotland, Northern Ireland, Ireland, Canada or Australia, the Law Society; and in other jurisdictions, the equivalent body. These are professional regulators' referral services, described as the fastest starting point for a non-lawyer who needs an attorney. The list appears in the message shown at the non-lawyer clearance gate of the launch-review skill, from Anthropic's product-legal plugin in the claude-for-legal repository.